**Disabling tools mid-conversation without breaking thinking**

A Claude API harness, library or gateway sometimes needs a turn with no tool use. Deleting `tools` from the request is the wrong method when earlier thinking is preserved, since the tool set is among the things compared when thinking blocks are replayed. Send the same `tools` as before and add this field, which the check does not currently compare:

```json
{"tool_choice": {"type": "none"}}
```